A deal team with confidential information memorandums (CIMs), offering memorandums, and other data room files in SharePoint or Egnyte can have Claude turn them into standardized Excel packs. Financials, customer lists, and contract terms are pulled out and organized, historical and projected financials are laid out together, key investment metrics are summarized, and the data is normalized for later comps analysis and modeling. This is the job of the due diligence data pack creation Skill, a research preview offered only to Claude for Financial Services users who sign up on the waitlist.